**Q: I figured every connector that Claude for Manufacturing supports is declared in its `.mcp.json` and comes along with the install. Correct?**

Only one is. Claude for Manufacturing works with four connectors: Microsoft 365, Oracle NetSuite, Infor M3 and Autodesk Fusion. Of these, Autodesk Fusion alone is declared in the plugin's `.mcp.json`, so its address is already set, though you still have to enable its server in the Fusion desktop app.

The other three are not declared by the plugin, and you enable them in Claude's connector settings. Microsoft 365 covers documents, mail and the export folder, while NetSuite and Infor M3 are the two ERP options, of which a plant connects one.